**Calling internal services without storing a credential in Claude**

Suppose Claude Tag needs to reach your internal services, and you don't want a long-lived credential for them stored in Claude. The credentials can stay on your side: Claude presents a signed identity token with a short life, stating which organization and which agent (Claude's identity in a single Slack channel) is asking. A service that you operate inspects the token, works out what that agent is permitted, and passes the call along with credentials you control. Claude Tag calls this intermediate service a gateway.